**Former names in a Claude Tag Bundle repository list**

A former name is a repository or GitHub organization name that has since changed on GitHub but survives in your own saved copy of a Bundle's repository list. The Claude Tag API (beta, Claude Enterprise organizations only) refuses a former name when you update the Bundle's repositories. There are exceptions when another repository or GitHub organization has taken the name. If the API accepts the name in one of those cases, the request can grant access to a different repository than the one you meant.